**What App Attest proves, and what it leaves to the app**

A security reviewer looking at an iOS or macOS app that talks to Claude needs to separate the guarantees of App Attest from the work that remains. App Attest authenticates apps that call the Claude API directly from the device. Apps use it through the Claude for Foundation Models Swift package, a beta that requires the OS 27 betas.

| Concern | Position under App Attest |
|---|---|
| An API key extracted from the binary | The app ships no API key. |
| A proxy to run and defend | The developer operates none. |
| A tampered or counterfeit build | Each installation must prove, through Apple's App Attest service, that it is a genuine, unmodified build of the app registered in the Claude Console. |
| Reach of a token | It is scoped to the workspace and can only send messages and count tokens. |
| Lifetime of a token | It expires after 1 hour. |
| Who the user is | The token does not say. |

The last row deserves the most attention. Anthropic issues the short-lived token once the installation has proved itself, and the usage is billed to the developer's workspace. Nothing in that exchange names the person holding the phone or the Mac. A journaling app that wants to allow each account twenty summaries a day therefore has to implement that rule in the app, because App Attest recognizes the app and carries no end-user identity.

The reviewer should also confirm the destination of the traffic. App Attest authentication is available only when requests go to the Claude API at `api.anthropic.com`.